**Which headers does the MCP credential validation call accept?**

*I'm writing a thin HTTP wrapper around the Claude API's beta vault endpoints and want to expose the right header options for `mcp_oauth_validate`. Which ones belong to it?*

Three optional headers are defined for `POST /v1/vaults/{vault_id}/credentials/{credential_id}/mcp_oauth_validate`, the endpoint that tests a stored MCP OAuth credential. `anthropic-version` takes a string, `anthropic-beta` takes an array of beta names, and `anthropic-workspace-id` takes a string. A typical request to `api.anthropic.com` sets `anthropic-version: 2026-10-21` and `anthropic-beta: managed-agents-2026-04-01`, plus an `Authorization` bearer header for the API key. The equivalent request on Claude Platform on AWS also sets `anthropic-workspace-id`, so your wrapper should allow for all three.